**My understanding is that Cox's Claude agents for sales and marketing were still only pilots. Is that accurate?**

No. In Anthropic's Q&A of June 25, 2026, Eric Pace, Head of AI at Cox Communications, said the systems were "running in production now and starting to scale." He was describing a set of multi-agent systems that Cox built for its B2B (business-to-business) marketing and sales funnel, all backed by Claude through Amazon Bedrock. They cover three kinds of work:

- lead validation and enrichment
- campaign creation and brief execution
- seller enablement